**Four jobs for Claude Cowork, compared**

Anthropic presents Claude Cowork, its product for handing Claude tasks in a user's files and tools, through several use cases. They differ in what Claude is given and what it returns.

| Job | What the user provides | What Claude returns, as Anthropic describes it |
|---|---|---|
| Recurring report | A schedule set once: daily, weekly or monthly | A deck built from numbers Claude pulls and compares with the previous period |
| Recurring close work | A folder of regional exports and budget files | A working spreadsheet with variances flagged and a note on what didn't reconcile |
| First-pass contract review | A folder of inbound agreements and the user's playbook | A memo per contract, with each departure Claude identifies cited to the clause |
| Sales read-back | A quarter of call notes | A memo on where every open deal stands, what the customer said was blocking it and which objections keep coming up |

Two of the outputs point back to their evidence. The contract memos cite clauses, and the sales memo quotes each item from the call note it came from.

Several outputs also report what remains unresolved. The close spreadsheet arrives with its note on unreconciled items, and the contract review marks the gaps that the playbook doesn't cover so the user can review them. Anthropic's example prompt for a recurring report, a Monday marketing readout drawing on Amplitude and Drive data, asks Claude to note "anything you couldn't pull."